## Saving the conversation before anything goes wrong

Recovery has to be prepared in advance when a Python application streams Claude API tool use through the beta tool runner. After a failure such as a `ValueError` from unparseable tool input, looping over the old runner a second time is not possible, and asking it for the messages is not possible either, because the Python runner has no `params` read. The only material for a restart is what the application wrote down while iterating: each assistant turn, plus the `tool_result` turn for those that continued with a tool call. This self-kept copy is called the mirrored history.